An admin setting up role-based permissions in Claude Enterprise may open a group and find names from a different organization. Those people have no access to the admin's organization, since the custom roles attached to the group grant capabilities only to members of that specific organization. The unfamiliar names appear when several organizations share one parent: group management happens at the parent organization level, and the groups propagate down to all child organizations.